# Airwallex Developer: an MCP server for integrating with Airwallex

Airwallex Developer is a connector listed in the Claude marketplace under the tagline "Integrate with the Airwallex Platform using Claude." It is a Model Context Protocol (MCP) server, and its intended users are developers who are building an integration with Airwallex capabilities.

The server brings three kinds of resources directly to Claude. The first is Airwallex documentation, the second is API references, and the third is sandbox testing tools. The first two are reference material that a developer consults while working out an integration. The third is for testing in the sandbox, meaning the Airwallex test environment.

The marketplace listing describes this combination as "developer lifecycle support from knowledge search, to troubleshooting, to simulations and go-live testing." In the listing's account, the support begins with searching for information, continues through resolving problems, and extends to simulations and to testing for going live. These four stages are the listing's own description of the server's scope.

To get started, developers use their Airwallex sandbox credentials, which matches the server's inclusion of sandbox testing tools. The marketplace page for Airwallex Developer carries an "Add to Claude" link for adding the connector.